**Paging through a telemetry destination's workspaces: is `page` a number?**

*I've worked with plenty of APIs where you send `page=1`, `page=2` and so on. I planned to do the same with the Claude API endpoint that lists a telemetry destination's workspaces. Will that work?*

The `page` parameter of List Telemetry Destination Workspaces is not a page number. It is an optional string that takes an opaque cursor, copied from the `next_page` field of a previous response. The loop for `GET /v1/organizations/telemetry_destinations/{destination_id}/workspaces` goes like this:

1. Send the first request with no `page` parameter.
2. Read `next_page` from the response.
3. If it holds a string, send that string as `page` in the next request.
4. Stop when `next_page` is null, which marks the last page.